A recipe app's backend switches its model from Claude Opus 5.5 to Claude Opus 5.6, and requests start failing although the payload is otherwise unchanged. The Claude API deployment gets a 400 error. A second deployment, on Claude Models on Google Cloud (Google managed), gets a 403.

Data retention is a likely cause to check. Claude Opus 5.6 requires 30-day data retention unless the organization is eligible to use it with zero data retention (ZDR). Claude Opus 5.5 has no such requirement, which explains how the same traffic could have worked before. A request that doesn't meet the requirement gets a 400 on the Claude API. On the Google managed offering, it gets a 403 until data sharing is turned on.

Organizations that use Legacy ZDR or a cloud platform should find out whether they need to turn on retention before they move to `claude-opus-5-6`.